# Timeline of a browser use exchange

Follow one task through Claude's browser use tool (`browser_toolset_20260801`), with `claude-opus-5-6` on the Messages API. The prompt is "Open example.com/docs and tell me how to get started."

**Moment 1: the application sends the request.** The `tools` array includes the browser toolset entry.

**Moment 2: Claude asks for two actions.** In this example the response has `stop_reason: "tool_use"` and two `tool_use` blocks. The first calls `navigate` with `{"url": "https://example.com/docs"}`. The second calls `read_page` with `{"filter": "interactive"}`.

**Moment 3: the executor works.** The executor is the application code that drives the browser and produces tool results. It loads the page, then reads it.

**Moment 4: the results go back in the next request.** The two results have different contents. The `navigate` result combines two block types, a line of text and a `browser_state` block that reports the loaded tab:

```json
[
  { "type": "text", "text": "Navigated to https://example.com/docs" },
  {
    "type": "browser_state",
    "tabs": [
      {
        "tab_id": "tab-1",
        "title": "Documentation",
        "url": "https://example.com/docs",
        "active": true
      }
    ]
  }
]
```

The `read_page` result is text, and every element in it carries a reference in square brackets:

```
link "Documentation" [ref_1]
link "Getting started" [ref_2]
textbox "Search docs" [ref_3]
button "Search" [ref_4]
link "Pricing" [ref_5]
```

**Moment 5: Claude can act on a reference.** Its next turn can click `ref_2` to open the getting-started page, without first finding the link in a screenshot.